# Incident review: a report generator after its move to Claude Sonnet 5.6

**Summary.** A nightly job that calls the Claude Messages API was pointed at `claude-sonnet-5-6`. It failed twice, for unrelated reasons.

**First failure: every request was rejected.** The job had run with thinking off on its previous model and still sent a `thinking` field. Claude Sonnet 5.6 answers a thinking type of `"disabled"` or `"between_tools"` with a 400 error, and no effort level changes that. Adaptive thinking is always on for this model, which makes effort (`output_config.effort`, the setting for how many tokens Claude spends) the main lever over thinking volume and request cost. The team deleted the field, which is named `Thinking` in C# and Go. The recommended starting level for code that formerly ran without thinking is `low`.

**Second failure: runs ended with no report.** An engineer skipped that advice, set effort to `max`, and left the output limit small. Thinking tokens count toward `max_tokens` (`maxTokens` in Java and PHP, `MaxTokens` in C# and Go), and Claude Sonnet 5.6 can use up the limit before it answers, most of all at `max`. Either lowering effort or raising the limit fixes this. The ceiling is 128,000 tokens, and a large limit calls for streaming the response.

**Follow-up actions.**

1. Retest every effort level. Claude Sonnet 5.6 calibrates its levels differently from Claude Sonnet 5.5.
2. Audit other jobs that omit effort. They now run at `medium`, one level below the default of earlier Sonnet models that support effort.
3. For jobs whose difficulty shifts partway through a conversation, use per-message effort, which on supported platforms changes the level and keeps the prompt cache.